**Which env vars does my pod need for Claude API federation with Idira SWA and spiffe-helper?**

Five of them. In an Idira Secure Workload Access (SWA) setup, spiffe-helper writes the workload's JWT-SVID (a short-lived token carrying its SPIFFE ID) to a file, and Workload Identity Federation exchanges that token for an Anthropic access token. The Anthropic SDK finds your federation rule and the file through these variables:

| Variable | Value |
| --- | --- |
| `ANTHROPIC_FEDERATION_RULE_ID` | Your federation rule's ID |
| `ANTHROPIC_ORGANIZATION_ID` | Your organization's ID |
| `ANTHROPIC_SERVICE_ACCOUNT_ID` | Your Anthropic service account's ID |
| `ANTHROPIC_WORKSPACE_ID` | Your workspace's ID |
| `ANTHROPIC_IDENTITY_TOKEN_FILE` | `/run/swa-agent/anthropic/token` |

The service account ID refers to the Anthropic service account that your workload acts as, not the pod's Kubernetes service account.